The weekly-prep-brief skill belongs to the partner-built Common Room plugin in Anthropic's knowledge-work-plugins repository on GitHub. Its briefing guide, the file `references/briefing-guide.md`, tells Claude to calibrate how deeply it researches each meeting according to the type of account involved. Three depth levels appear in the guide: Full, Standard and Minimal. A table pairs six account types with these levels, running from strategic accounts, which get Full depth, to quick check-ins with small accounts, which get Minimal depth.